A pub-quiz question generator condenses its whole conversation between rounds, while the host takes a break and the app waits. Its developer has heard that shortening a history can affect Claude's earlier thinking and wonders whether extra handling is required.

For this app, none is. It uses compaction on demand, the beta Claude API feature that returns a summary block to replace older messages. The rules on compaction and preserved thinking matter only when both of these are true:

1. The app sends thinking blocks back on a model with preserved thinking.
2. The app keeps recent turns word for word, or compacts in the background.

The quiz app does neither thing in the second item, so it can skip the topic whichever Claude model it uses. Should it later keep the last round verbatim while returning thinking blocks on such a model, the conditions would apply.